A frontend contractor has been asked to build a new interface on top of a mail assistant's server. Before writing any component, she wants to know what kinds of messages will travel over the live connection and in which direction.

The server follows the listeners design of the email-agent demo, a TypeScript project in the Claude Agent SDK demos repository (anthropics/claude-agent-sdk-demos). Listeners are scripts that watch for email events and run custom logic. The design defines three WebSocket message types, distinguished by their `type` field:

- `listener_notification` is sent when a listener is triggered.
- `listeners_update` broadcasts the active listeners.
- `listener_toggle` goes from client to server to enable or disable a listener.

Her interface therefore needs to handle two incoming types, showing an alert for the first and refreshing its list for the second. It sends the third when a user flips a switch.